**I passed `limit=20` to the Claude Enterprise Spend Limits API list call in the Python SDK, expecting 20 members at most, and my loop printed far more. Bug?**

That is the intended behavior. `limit` controls how many results come in each page, not how many you get overall. The SDK requests further pages as your loop advances, and the `ant` CLI pages through results for you too.

```python
client = anthropic.Anthropic()

effective_limits = client.beta.organization.spend_limits.effective.list(limit=20)

for count, effective_limit in enumerate(effective_limits, start=1):
    print(effective_limit.period_to_date_spend)
    if count == 20:
        break
```

Without the `break`, this loop would visit every current member, fetched 20 per page. When you want a fixed total, count the results and stop in your own code as shown.